Revoking a connect token on a Claude Enterprise MCP tunnel treats new and existing connections differently. From the revoke onward, the token can't be used to open a new connection. Connections that it opened earlier are not all cut at that moment: they end within about 5 minutes. If Anthropic's token check is having an outage, the limit for those open connections is 1 hour instead. An Owner performs the revoke from the token's three-dot menu under **Connect tokens** on the tunnel's page.